The Tunnels API, which serves paths under `/v1/tunnels` in the Claude API, supersedes the Admin API endpoints at `/v1/organizations/tunnels`. Those Admin API endpoints have not been removed; they stay available during a migration window. The Tunnels API is itself a research preview, needs the `anthropic-beta: mcp-tunnels-2026-06-22` header, and may change without a deprecation period.